# How to Run a Rivet Event Receiver on AWS Lambda

Among the five high-level Rivet scenarios in the Zoom plugin's rivet-sdk skill (partner-built, in the anthropics/knowledge-work-plugins repository), four are named for an application: a Team Chat standup bot with channel intelligence, an ISV admin automation service, Video SDK API operations with a recording workflow, and a multi-tenant event router. The remaining one is named for a deployment, an event receiver on AWS Lambda. It combines a product-specific Rivet client with `AwsLambdaReceiver`.

**Step 1: Give the client a Lambda receiver.** When instantiating the product-specific client, set its receiver as in this fragment, where the dots stand for arguments that are not spelled out:

```js
receiver: new AwsLambdaReceiver(...)
```

**Step 2: Export the handler.** The Lambda handler that you export passes its work on to the handler obtained from this call:

```js
await client.start()
```

**Step 3: Reproduce the setup locally.** Use API Gateway or serverless-offline for local parity, meaning a local run that matches the deployed one.

**Before deploying, check the two risks that the skill attaches to this scenario.**

- *User OAuth expectations.* A design may count on User OAuth while using a receiver flow that does not support it. Confirm what authentication the application assumes before committing to this receiver.
- *Secret token mismatch.* The secret token can differ across Lambda environments. Compare the value in each environment where the function runs.